**Q: We push Claude Code settings from the claude.ai admin console. Some developers get a security prompt and others never see one. What decides that?**

Claude Code v2.1.315 or later skips the security approval dialog in an interactive session and applies server-managed settings (configuration that organization Owners deliver from Anthropic's servers) without asking, but only when all three conditions hold:

1. The settings come from `api.anthropic.com`, fetched with a Team or Enterprise claude.ai login saved by `/login` or `claude auth login`.
2. `forceLoginOrgUUID` in the machine's MDM policy or managed settings file is unset or includes the login's organization.
3. On v2.1.337 or later, where the machine has no `forceLoginOrgUUID`, its `allowedAdminConsoleOrgUUIDs` setting is unset or includes that organization.

Other interactive sessions that can show the dialog ask first about settings needing approval.